**Can off-the-shelf Go tooling read `verifier_key`, or do I need to unpack it by hand?**

For ECDSA keys, existing tools work. Any tlog-tiles tooling that supports ECDSA note keys accepts the string, including the Go module `github.com/transparency-dev/formats`. If you unpack it yourself, know that in the Access Transparency transparency log (beta, Compliance API) the base64 part decodes to a type identifier and then the DER-encoded public key. For `ecdsa_p256_sha256`, the identifier is the single byte `0x02`. For `ml_dsa_65`, it is the byte `0xff` followed by the text `axt.anthropic.com/ml-dsa-65`. Check `algorithm` first, and skip a key that you do not support before parsing its `verifier_key`.